Olga administers the build servers at a small insurance software firm. A developer has asked her to prepare a machine for a new agent project, and the shared image still carries Node.js 16. Before she approves it, she needs to know whether the runtime is recent enough.

The project uses the TypeScript Claude Agent SDK, Anthropic's package for programmatically building AI agents with Claude Code's capabilities. That package, `@anthropic-ai/claude-agent-sdk`, lists Node.js 18+ as its Node.js version, meaning version 18 or later. Node.js 16 falls below the listed range, so Olga upgrades the image to Node.js 18 or newer. The developer can then install the SDK:

```sh
npm install @anthropic-ai/claude-agent-sdk
```